**Wain Kellum on customer experience versus efficiency**

Canto CEO Wain Kellum ranked the customer experience above efficiency when describing the company's move to an agentic operating model, meaning one in which AI agents carry out much of the work. In Anthropic's "Voice of the CEO" interview about Canto's use of Claude, he put it this way: "If we over-optimize for efficiency at the customer's expense, we've failed." Canto makes digital asset management software used by thousands of organizations for their brand content.